For a message that one customer pays for under Claude Platform Linked billing (beta), swap your operator service account's credential for that customer's OAuth access token. First unset `ANTHROPIC_API_KEY`, since some clients prefer the key and the charge can then fall on you. The Anthropic Python SDK takes the token as `auth_token`:

```python
client = anthropic.Anthropic(auth_token=customer_access_token)

message = client.messages.create(
    model="claude-opus-5-6",
    max_tokens=1024,
    messages=[{"role": "user", "content": "Hello, Claude"}],
)
```

Raw HTTP requests omit `x-api-key` and carry the token as a bearer token in the `Authorization` header. The `ant` CLI reads it from `ANTHROPIC_AUTH_TOKEN`.